A support ticket reaches the maker of a usage dashboard: one customer's staff use Claude's classic browser side panel daily, yet the chart for it stays at zero. The same query works for every other customer.

The query reads the Compliance API local session endpoints (`/v1/compliance/apps/sessions/local`, Claude Enterprise only) and counts sessions whose `product_surface` is `claude_in_chrome`. Those are Claude in Chrome conversations that run on the user's machine, in the classic side panel or from a scheduled shortcut. They are not captured in two situations: while HIPAA readiness is enabled for the organization, and while zero data retention (ZDR) is in effect for those sessions.

The developer should ask the customer whether either applies before debugging further. If one does, retries won't help, and the dashboard should say "not captured" in place of a zero.